Someone who runs a website and wants a say over whether its material appears when Claude searches the web has options from Anthropic, and so does a person who comes across something problematic in Claude. The first person acts as a site owner, controlling what Claude outputs based on web search can show. The second acts as a user or member of the public, reporting either content that another Claude user has shared publicly or content received directly in a Claude output. Both paths belong to Anthropic's process for reporting, blocking and removing content from Claude.